"No minutes generated," says the error banner in a city-council transcription tool, even though Claude Sonnet 5.5 streamed pages of text before it stopped. The tool treats an empty `content` array as a failure.

The tool runs on Resumable Messages, the beta enabled by the `resumption-2026-10-08` header. There, `content` holds only complete blocks. When the last response of a turn stops partway through a block, that block is left out, and `content` can be empty. The unfinished text is still available in two places: the response's `incomplete_content` field and the block's stream events. An item looks like this:

```json
"incomplete_content": [{ "type": "incomplete_text", "text": "An ind", "citations": null }]
```

The app can show that partial output to the clerk unless `stop_reason` is `refusal`. `incomplete_content` is informational, so its items never go back into `messages`.